**Q: Custom role on Claude Enterprise. I can open Members but can't add anyone. Bug?**

Probably not a bug. The Members page in organization settings requires the User Management admin permission on a custom role, at either View or Manage. A role with View gets the page in read-only form, so adding, editing, and removing members are all unavailable.

To make changes, you need User Management set to "Can manage," which covers inviting members, changing member roles, removing members, and managing pending invitations. Ask an Owner, a Primary Owner, or someone whose custom role has Identity & Access set to "Can manage" to raise the level under Organization settings > Roles.